`client.files.retrieveMetadata(fileId)` answers questions about exactly one stored file. Given an ID, this Claude API TypeScript SDK method returns an object whose fields include `filename` and `size_bytes`, which covers the case where only the name or size is needed. It is part of the Files API, out of beta and used with no beta header on SDK 0.119.0 or later. Neither Amazon Bedrock nor Google Vertex AI provides the Files API.

```typescript
import Anthropic from "@anthropic-ai/sdk";

const client = new Anthropic();
const meta = await client.files.retrieveMetadata("file_011CNha8iCJcU1wXNR6q4V8w");
console.log(meta.filename, meta.size_bytes);
```